For every way a job can be rejected, a print shop's developer has written a canned apology: too many copies, unknown paper size, bad pickup date. The list keeps growing, and none of the replies helps the customer move forward.

Passing the failure to Claude is the better fit. On the Claude API, a `tool_result` block returns a tool's outcome, and `is_error: true` marks it as failed, with the error message as its `content`. Claude reads that text and can retry with corrected input, ask the user for clarification, or explain the limitation.

Anthropic's "Build a tool-using agent" tutorial shows this with `claude-opus-5-6`. A 15-person invite triggers "Too many attendees (max 10)", and the expected reply explains the limit, then offers to split the meeting into two sessions or take a list of 10 people to prioritize. The print shop can send its rejection messages the same way.